**I finished migrating to `anthropic` 1.x in Python, repeated my searches for the old patterns, and still get hits for `httpx` and `output_format`. Does the count have to reach zero?**

No. Some leftover matches are legitimate and need no change. Typical ones:

- **Unrelated `httpx` use.** The SDK's HTTP layer moved to `httpx2`, the maintained fork, but code using `httpx` for other purposes can stay.
- **`Raw*` names** that a search happens to match.
- **`output_format=Model` on helpers**, where the value is a model class:

```python
client.beta.messages.parse(..., output_format=Order)
```

The standard to meet is that every remaining hit has a reason. Go through them one at a time and write the reasons down for reviewers; a hit you can't justify still needs attention.